A team that has been using the earlier Claude in Slack keeps its existing app when it moves on, and no separate setup sequence applies to it. The admin still opens the listing at claude.com/claude-for-slack and installs again, which lays the app with its current permissions over the installed one and preserves the settings. This reinstall through **Add to Slack** is part of pairing a workspace for Claude Tag on Team and Enterprise plans.